**Q: I'm new to building Claude Code plugins. Is there any written guidance on making a slash command that asks the user questions partway through?**

Yes. The plugin-dev plugin in Anthropic's `anthropics/claude-plugins-official` repository includes a skill called command-development, which teaches how to write Claude Code slash commands. One of its reference files, `plugins/plugin-dev/skills/command-development/references/interactive-commands.md`, is titled "Interactive Command Patterns" and covers this case. It describes itself as a guide to creating commands that gather user feedback and make decisions through the AskUserQuestion tool, which presents the user with questions and a set of labeled options. The guide explains when to use the tool, what parameters it takes, and how to structure both a basic setup command and a multi-stage workflow.